# Worked example: registering the "Get Time" MCP App in TypeScript

Suppose you want a Model Context Protocol tool that returns the server's time and shows it in an interactive interface, which is what an MCP App provides. Start by naming the UI resource. The `ui://` scheme marks it for hosts as an MCP App resource, and the path that follows is arbitrary, so `ui://get-time/mcp-app.html` is simply a readable choice.

Next, write a `createServer()` function that builds the server and performs both registrations:

```typescript
import { McpServer } from "@modelcontextprotocol/server";
import {
  registerAppTool,
  registerAppResource,
  RESOURCE_MIME_TYPE,
} from "@modelcontextprotocol/ext-apps/server";
import fs from "node:fs/promises";
import path from "node:path";

const resourceUri = "ui://get-time/mcp-app.html";

function createServer() {
  const server = new McpServer({ name: "My MCP App Server", version: "1.0.0" });

  registerAppTool(
    server,
    "get-time",
    {
      title: "Get Time",
      description: "Returns the current server time.",
      _meta: { ui: { resourceUri } },
    },
    async () => ({
      content: [{ type: "text", text: new Date().toISOString() }],
    }),
  );

  registerAppResource(
    server,
    resourceUri,
    resourceUri,
    { mimeType: RESOURCE_MIME_TYPE },
    async () => {
      const html = await fs.readFile(
        path.join(import.meta.dirname, "dist", "mcp-app.html"),
        "utf-8",
      );
      return {
        contents: [
          { uri: resourceUri, mimeType: RESOURCE_MIME_TYPE, text: html },
        ],
      };
    },
  );

  return server;
}
```

This function is handed to `createMcpHandler` from `@modelcontextprotocol/server`, as in `createMcpHandler(createServer)`. It runs once for each request, which keeps concurrent requests from sharing a server.

Now trace one call. The host invokes `get-time`, whose `_meta.ui.resourceUri` holds the `ui://` address. The host requests that resource, and the `registerAppResource` handler responds with the bundled HTML read from `dist/mcp-app.html`. The interface is rendered, and the timestamp returned by the `registerAppTool` handler is passed to it upon arrival.